**Are mocks in `claude plugin eval` always canned text? I need a fake server that remembers earlier calls, and another that returns a failure.**

Both are possible through the mock file's frontmatter in a Claude Code plugin eval suite. The `type` key defaults to `fixed`, which returns the body as written. With `type: agent`, the body becomes instructions for the judge model, which plays the server for the run and sees earlier calls as history.

For the failure, keep a `fixed` mock and set `error: true` (the default is `false`), which returns the body as a tool error:

```markdown
---
type: fixed
error: true
---
Rate limit exceeded.
```

`error` works only with `fixed`. Conversely, `abort_when` works only with `agent`. It is unset by default and holds prose listing the only conditions under which the agent may abort the run.